Halfway through registering a gym-class reservation site for login with Claude accounts, a developer stalls: he chose a confidential client because the site has a server, but he has no secret or token issuer ready. He can still finish. When creating an OAuth app for signing in with Claude (beta) in the Claude Console, a confidential client clicks **Continue** and then **Skip for now**, and sets up client authentication afterward on the app's **Client authentication** tab. A public client ends the form differently, by clicking **Create**. Either way, the new app's page shows the client ID, which is public and needs no hiding. Branding comes next on the **Appearance** tab: he adds the site's homepage, clicks **Save changes**, and then uploads the logo.